A nightly build or a long-running service that uses the Claude Platform `ant` CLI falls outside what `ant auth login` is meant for, since that interactive sign-in targets local development and scripting on one's own machine. CI, servers and containers authenticate non-interactively through Workload Identity Federation (WIF). Profiles in `ant`, the named records that hold authentication settings, have a place for it: their configuration file includes a federation block.